Stop, keep reading, or report and stop: a Python client following workflow runs (executions of multi-agent programs written by the agent) in Claude Managed Agents (beta) makes one of these choices at every idle. It stops on `end_turn` if the `open_runs` dict of unfinished runs is empty, continues on `requires_action`, and prints other reasons before leaving. Add your own handling for `budget_reached`, `retries_exhausted` and `refusal`. A `session.status_terminated` event exits as well. The value behind each idle choice is `event.stop_reason.type`.

```python
for event in stream:
    if event.type == "session.status_terminated":
        break
    if event.type == "session.status_idle":
        reason = event.stop_reason.type
        if reason == "end_turn":
            if not open_runs:
                break
        elif reason != "requires_action":
            print(f"Session idle: {reason}")
            break
```